**Running self-hosted Claude Managed Agents on Cloud Run with the `vertex` provider. Do I still have to supply a Google credentials file?**

Not necessarily. Under `inference.provider: vertex`, which sends model calls to Claude Models on Google Cloud (Google managed), a self-hosted Claude Managed Agents server authenticates with Google Application Default Credentials. Those are either the file named by `GOOGLE_APPLICATION_CREDENTIALS` or the service account attached by Compute Engine, Cloud Run, or GKE. On Cloud Run, the attached service account can do the job.

Whichever identity is used, confirm three things:

- It holds the `roles/aiplatform.user` role on the project.
- The `aiplatform.googleapis.com` API is enabled in the project.
- The Claude models your agents use are enabled in the project.